**Moving off a Claude Sonnet model with the reasoning intact**

A switch from a Sonnet model to Claude Haiku 5.5, Claude Fable 5.1, or Claude Mythos 5.1 leaves the earlier thinking blocks unread, whether Claude Sonnet 5.5 or Claude Sonnet 5.6 wrote them. The other destinations with preserved thinking differ by version. Reasoning from Sonnet 5.5 remains readable on Sonnet 5.5, Sonnet 5.6, Claude Opus 5.5, Claude Opus 5.6, Claude Fable 5.2, and Claude Mythos 5.2. If Opus 5.6 is the only different model that can use the blocks, they came from Sonnet 5.6.